**Q: Is there a quick rundown of the optional knobs I can add to an entry in the Claude API `tools` array?**

There are six optional tool definition properties, and together they control loading, callers and input validation:

- `cache_control` places a prompt-cache breakpoint at the tool.
- `strict` makes tool names and inputs follow your definitions.
- `defer_loading` holds the tool back until tool search loads it.
- `allowed_callers` limits who can call the tool.
- `input_examples` supplies sample inputs.
- `eager_input_streaming` switches between fine-grained and buffered input streaming.

Support depends on the tool type. For instance, `eager_input_streaming` works only on user-defined tools, `input_examples` is unavailable on server tools, and the wait tool (`wait_20261101`) takes nothing but `cache_control`.